**I'm building an MCP tool that comes with its own UI. Can the MCP Inspector actually show that interface, or do I only get JSON back?**

It can show it. Tools that carry UI are called MCP Apps, and the MCP Inspector web client has an Apps tab for them, which appears when the connected server exposes MCP App tools. The tab renders your app inside a sandboxed iframe that is served from a separate port from the Inspector page, and it exercises the `ui/*` bridge, so you are testing more than a static render.

Below the frame are panels for what the app's view sends out: its `ui/message` submissions and its `notifications/message` logs. You can use the interface and read its output on the same screen.